Before handing a Linux test box back to the development team, a QA tester wants to confirm that the sound setup for their Zoom app is complete. She needs a short checklist of commands covering whether the service is up, which devices exist, and what the settings say.

The verification steps in the Zoom plugin's PulseAudio guide for the Zoom Video SDK on Linux (partner-built/zoom-plugin, anthropics/knowledge-work-plugins) answer those three questions:

```bash
pulseaudio --check && echo "Running" || echo "Not running"

pactl list sinks short
pactl list sources short

cat ~/.config/zoomus.conf
```

The first line prints "Running" or "Not running". The two `pactl` commands list audio devices, sinks and then sources. The last prints the Zoom config file, which the guide's setup fills with `[General]` and `system.audio.type=default`.